**Q: Zoom Meeting SDK, Windows, C++. How do I list who's sharing their screen right now?**

Call `GetViewableSharingUserList()` on the `IMeetingShareController`, which you obtain from the meeting service with `GetMeetingShareController()`. The result is an `IList<unsigned int>*` holding the user IDs of the people currently sharing. `GetCount()` tells you how many entries it has, and `GetItem(index)` reads one ID. The share capture example in the partner-built Zoom plugin (Anthropic's knowledge-work-plugins repository) checks for a null or empty list before reading an entry. In this excerpt, `g_shareController` is the share controller pointer:

```cpp
IList<unsigned int>* sharingUsers = g_shareController->GetViewableSharingUserList();

if (!sharingUsers || sharingUsers->GetCount() == 0) {
    std::cout << "No one is sharing" << std::endl;
    return 0;
}

unsigned int userId = sharingUsers->GetItem(0);
```